A developer is building a voice kiosk for a museum. Visitors ask where an exhibit is, and Claude either replies or calls a map lookup tool. He wants to remove the pause before anything happens, and he needs to know what the response will look like afterwards and whether his effort setting becomes pointless.

With thinking turned off in a Messages API request, on a model that allows it, Claude starts its answer or its first tool call right away. The response has no reasoning blocks. Effort keeps working: it still applies to the text Claude writes and to the tool calls it makes. On Claude Haiku 5.5 he sets `thinking.type` to `"disabled"`, at `high` effort or lower. On Claude Sonnet 5.5 the value is `"between_tools"`, with the same effort limit, and progress updates still arrive as thinking blocks.